Review by qualified financial professionals should come before any output goes into financial reporting, a regulatory filing or audit documentation. That condition covers all outputs of the Finance & Accounting plugin that Anthropic publishes in anthropics/knowledge-work-plugins. Its README draws a line between assistance and advice: helping with finance and accounting workflows is within the plugin's role, while giving financial advice, tax advice or audit advice is not.